Fetching everything each night looks wasteful to a developer at a museum consortium, who maintains a dashboard of the Claude plugins that staff can use. She proposes keeping yesterday's rows and refreshing only the plugins whose timestamps changed.

For a security inventory built on the Plugins API (Claude Enterprise organizations only), the full list is the right read on every run:

```
GET /v1/organizations/plugins?limit=100
```

Page through it until `next_page` is `null`, and read two fields from each plugin: `reach`, which summarizes how far the served version reaches on members' machines and beyond, and `content_scan`, its scan result.

There are two reasons to cover every plugin. The `updated_at` field can miss changes, such as a scan verdict that arrives later. And a plugin removed by a Git synchronization or an account deletion disappears without an event, so only the full list shows that it is gone. The key needs `read:plugins`.